# Continuity between reviews through a resumed session

The Claude Cookbook recipe "Build a scheduled repository reviewer", published August 26, 2026, uses the Claude Agent SDK in Python to review a repository on a recurring schedule. The first review runs cold, meaning that no earlier session is resumed. It reads the whole repository and ends with a verdict, finding ids and a `session_id`. The follow-up review hands that `session_id` back as the session to resume, which is the `ClaudeAgentOptions(resume=...)` setting, and requests the follow-up output schema. The recipe's own `run_review` helper takes the id as `resume_session_id`:

```python
second = await run_review(
    repo=REPO_DIR,
    label="run-2",
    prompt=FOLLOW_UP_PROMPT,
    schema=FOLLOW_UP_REVIEW_SCHEMA,
    max_turns=FOLLOW_UP_MAX_TURNS,
    resume_session_id=first.session_id,
)
```

Both reviews in the recipe's recorded run reported the same session id.

The follow-up prompt opens by telling the agent to list the repository's files again and read the sources as they stand now. Without that step, a resumed agent can answer from files it already read and miss a new one. The prompt then asks for the prior review's id in `previous_review_id`, the prior finding ids in `previous_finding_ids`, findings that still apply under their earlier ids, ids that no longer apply in `resolved`, new problems as new findings, and the new review's id echoed as `review_id`.

Those reply fields feed a printed `RESUME-LINK` line. Its `same_session` field compares the two session ids, `prior_review_id_echoed` checks `previous_review_id` against the first review's id, and `recalled_findings` counts the run 1 finding ids that came back, for example 2/2.

Scheduled use needs a persistent host, since resuming works only if two local files survive between cycles: the `.last_review_session` session file and the session transcript that the SDK writes.